A lead time of more than 90 days applies to replacing the certificate authority (CA) of a Claude Enterprise MCP tunnel that uses the **Your own CA** option. Count back from the date shown on the tunnel's page, since that page's 30-day warning arrives too late. With this option the server certificate renews inside the install, which is also where you read its expiry and verify that renewal is running.